**Q: A teammate told me that memory stores for self-hosted Claude Managed Agents sandboxes are already generally available, so there's no beta header to think about. Is that right?**

Your teammate is mistaken. Using memory stores in self-hosted sandboxes, where your own worker downloads each store and syncs the agent's changes back, is a beta feature on the Claude API. The beta header for it is:

```
managed-agents-2026-04-01
```

The header carries the Managed Agents name, with no mention of memory or self-hosting in it, so copy the string exactly, including the date at the end.